**Q: I wrapped my Java tool runner call in try/catch, expecting exceptions from my tool function to bubble up so I could rewrite them. They never arrive. Is that a bug?**

No, that's how it works. The tool runner in the Claude API's Java SDK, a beta helper that runs tools and manages the conversation loop, catches any exception your tool's function throws. It automatically converts the exception into a tool result marked `is_error: true`, which goes to Claude so it can respond. Intercepting tool errors before they are sent is not currently supported in Java.

Move the try/catch inside the tool's function. Catch the exception there and return content you wrote yourself, which puts you in charge of what Claude reads about the failure.